**Reaching a removed member's Claude data**

After a user is removed from a Claude Team or Enterprise organization, remaining members lose access to that user's chats and private projects, yet the organization still has a way to obtain the user's data. In an Enterprise organization, any configured custom data retention settings continue to govern that data after the removal. The way to obtain it is a data export, run by the organization's Primary Owner, which includes the removed user's data.